**A Conversation About a Flat Test Score**

Two engineers are using the Claude API hill-climbing workflow (`/claude-api hillclimb`) to raise the eval score of a Claude-powered app, producing one variant per round.

**Ana:** I made three sensible edits in three rounds, and the test score never left the noise band. Should I write a fourth?

**Ben:** No. Two or three straight rounds like that mean the loop has stalled. Pause the content work and use one round to sort the failures by cause.

**Ana:** Several failing outputs look right to me, but the grader rejects them.

**Ben:** That bucket is grader disagreement. It also covers cases where the prompt requests one thing and the rubric scores another. You correct the grader, then re-grade every variant in place from the outputs you stored.

**Ana:** So I overwrite the old grades?

**Ben:** Compare old against new first. Count the cases that moved and check whether the variant ranking changed. If the earlier winner still wins and keeps its lead over baseline, carry on. If the order flipped or the lead shrank into noise, those rounds were tuned to the wrong signal. Then you show the before/after table and propose starting the loop again from baseline.

**Ana:** Another group passes on one run and fails on the next, with identical code.

**Ben:** Measure those flips against your round-over-round delta. When they are as large as the delta, that is the variance bucket, and the lever you have been pulling is at its noise floor.

**Ana:** What are my options there?

**Ben:** Report the best result so far, and offer either to raise the reps, meaning the repeated runs of each case, or to change target.